**Q: We linked our Claude Console organization to a vendor's app so that we pay Anthropic directly. Where do we cap what that app can spend, or disconnect it?**

Use the **Linked platforms** page in the Claude Console, which is where customers manage every link made through linked billing (beta). From there you can set a monthly spend limit for the vendor's platform and unlink at any time.

Members with the Admin or Billing role usually get an email that confirms a link after approval, and another if you unlink. Unlinking usually stops new calls within about 10 seconds, and calls already running finish and are billed to you. Platforms are advised to link to this page from their app.